**Clinical note extraction in the anthropics/healthcare repository**

Anthropic's anthropics/healthcare GitHub repository contains a healthcare plugin, and one of that plugin's skills is clinical-note-extract, named `clinical-note-extract-skill` in its SKILL.md. The skill turns free-text clinical notes into structured data that follows a schema the user defines. Two commitments shape its output. Every extracted value comes with a span, meaning the passage of the note that supports it, and every value that the note lacks comes back as an explicit null.

The skill is meant for requests phrased like "extract [variables] from this note", "abstract this chart", "pull structured data from these notes" or "what does this note say about [field]". It also applies when someone is building a chart-abstraction, registry or cohort dataset out of unstructured clinical text.

In its own description, the skill is an extraction primitive that other clinical tasks rest on. It names five of them: care-gap reasoning, adverse-event detection, trial-eligibility screening, prior-authorization evidence assembly and registry abstraction.

A run has four steps, and they do not change with the number of notes:

1. Define the schema, guided by `references/01-define-schema.md`.
2. Extract through `workflows/extract-batch.js`, which gives each note its own isolated worker.
3. Validate, by checking spans and running each field's `check`.
4. Report, guided by `references/03-review.md`.

Reading and verifying are therefore separate stages. A worker without tools extracts from a note first, and a deterministic pass then verifies the spans and codes.